An amateur astronomy club runs a stargazing-tips bot in Python on Cloud Run. Its maintainer needs one small function that returns Google's signed statement of which service account the bot runs as, addressed to Anthropic, and would like a library call to do the work.

This function is the token provider for Workload Identity Federation (WIF), which trades a Google identity token for a Claude API access token. Two Google modules, `google.auth.transport.requests` and `google.oauth2.id_token`, are sufficient:

```python
import google.auth.transport.requests
import google.oauth2.id_token

AUDIENCE = "https://api.anthropic.com"


def fetch_google_identity_token() -> str:
    request = google.auth.transport.requests.Request()
    return google.oauth2.id_token.fetch_id_token(request, AUDIENCE)
```

`AUDIENCE` is the same value that the Anthropic federation rule expects in its `audience` field. The maintainer passes the function to the Anthropic Python SDK's `WorkloadIdentityCredentials` as `identity_token_provider`, and the SDK calls it again before expiry.